Hundreds of encyclopedia-style articles on a history site need checking against what the web says today. No reader is waiting, so the developer would rather hand over the whole pile than loop through it live.

Batch processing fits, and every Claude server tool supports it. Checking many documents against current sources is a typical use, alongside enriching datasets with web information and running analysis code over many files. Inside a batch, the agentic loop, in which the API executes tool calls on the server, behaves as in synchronous requests but has a higher per-turn iteration limit.

An article that exhausts the limit comes back with `stop_reason: "pause_turn"`. A follow-up request carrying the returned content resumes it. In Python, with `prompt` as the original question and `paused_content` as what came back:

```python
messages = [
    {"role": "user", "content": prompt},
    {"role": "assistant", "content": paused_content},
]
```